Thinking block clearing, identified as `clear_thinking_20251015`, is a beta context editing strategy on the Claude API. It serves to manage context and prompt caching in conversations that carry thinking blocks from earlier turns. The Python SDK request below enables it and keeps thinking for the last 2 assistant turns:

```python
response = client.beta.messages.create(
    model="claude-opus-5-6",
    max_tokens=16000,
    messages=[{"role": "user", "content": "Hello"}],
    betas=["context-management-2025-06-27"],
    context_management={
        "edits": [
            {
                "type": "clear_thinking_20251015",
                "keep": {"type": "thinking_turns", "value": 2},
            }
        ]
    },
)
```